# Worked example: tuning a Kubernetes fleet of Claude Code self-hosted runners

A platform team runs Claude Code cloud sessions in a self-hosted environment, a feature in public beta on Team and Enterprise plans. Each runner, the process that hosts sessions on the team's infrastructure, lives in a fresh pod with an empty disk and exits after one session. No `checkout` hook is configured. Developers report three problems.

**Slow starts.** The team graphs `claude_code_self_hosted_runner_session_init_duration_seconds` and sees starts lasting minutes. The fleet's design explains it: with nothing on disk, the runner clones all of the session's repositories before Claude Code launches. Resumed sessions are just as slow, because resuming on an empty disk repeats the clone.

The team has two options. A pre-warmed checkout skips the fresh clone, and a team that already supplies one should confirm that the runner uses it. Because these runners clone and then exit after a single session, the team can also fetch less history by lowering `CLAUDE_RUNNER_FETCH_DEPTH` from its default of 50 commits. It tries a smaller value:

```bash
export CLAUDE_RUNNER_FETCH_DEPTH=10
```

Had the fleet used a `checkout` hook, the investigation would have moved to the hook itself, since a hook runs in place of the runner's clone.

**Pods killed while draining.** Kubernetes terminates some pods before the runner finishes draining. The team reads the value that the runner logs at startup and raises `terminationGracePeriodSeconds` to at least that number.

**Memory failures.** A few sessions end with `Out of memory. The kernel killed`. The remedy is to give the runner more memory, so the team increases the pods' allocation.